# Briefing: Connector Observability in Claude (June 8, 2026)

**What was announced.** On June 8, 2026, Anthropic published "Observability for developers building connectors," an announcement for the Claude apps. It introduced two capabilities for people who build connectors. Developers gained a way to monitor how their connectors perform across Claude products, and they gained the ability to submit connectors to the directory in-app.

**The dashboard.** The monitoring capability takes the form of a dashboard attached to connectors that have been published in Claude's directory. It shows how a connector is performing across Claude product surfaces. Anthropic describes three purposes for connector owners: to monitor their connectors, to debug them, and to improve them. The announcement describes the dashboard for published directory connectors specifically.

**Release status and location.** The dashboard was released as a public beta, available on the day of the announcement. It sits inside Claude itself, in Organization settings, under the entry named Directory.

**Scale of the directory.** According to Anthropic, the directory held over 300 third-party connectors at the time of the announcement, and those connectors were used by millions of people every day. Both figures are Anthropic's own and describe the directory as of June 8, 2026.

**In brief:**

- Date: June 8, 2026
- Status at launch: public beta
- Where: Claude, Organization settings, Directory
- For whom: owners of connectors published in the directory